On a language-tutoring website, students stare at an empty chat bubble until the agent's whole reply drops in at once. Mei, the front-end developer, has been faking a typing effect by revealing the finished text one letter at a time.

Her app follows a Managed Agents session through the beta Stream Events endpoint of the Claude API, and the optional `event_deltas[]` query parameter gives her real previews:

```
GET /v1/sessions/{session_id}/events/stream?event_deltas[]=agent.message
```

With the parameter set, that connection also receives streaming deltas, named `event_start` and `event_delta`, while an event is still being produced and before the event itself arrives. Deltas are best-effort, so Mei should treat them as a draft. When the final event is produced, it carries the complete content, and she can replace the draft in the bubble with it.